**A scheduler placeholder, then a bare clock time**

A brewery's scheduled report fails twice in one morning. First the scheduler leaves its start-date placeholder unfilled. After a quick patch, the job sends a date and time with nothing after the seconds.

Both failures are 400 `invalid_request_error` responses from the Claude Compliance API. A `created_at.*` or `updated_at.*` value that cannot be parsed as a date or timestamp gets a message such as:

```text
created_at.gte: Input should be a valid datetime or date, invalid character in year
```

The local session list, which covers sessions run on users' machines, also refuses a timestamp lacking an offset:

```text
created_at.gte: Input should have timezone info
```

One format avoids both: RFC 3339 with an explicit UTC offset, such as `2024-03-01T00:00:00Z` or `2024-03-01T00:00:00+00:00`. The job should confirm that the placeholder was filled and include the offset every time.